Runs of a Claude Managed Agents agent that carry no customer-named principal still report an execution principal, shown as `{"type": "service_account"}`. A Terraform configuration therefore always finds a value when it asks which principal an agent's runs use. The Anthropic provider returns this in the read-only `execution_identity` attribute of its `anthropic_beta_agent` data source.

```hcl
output "run_principal" {
  value = data.anthropic_beta_agent.lookup.execution_identity
}
```